# How the social-content-engine Calendar Persists Between Sessions

Anthropic's Small Business plugin, published in the GitHub repository anthropics/knowledge-work-plugins, includes a skill called social-content-engine. The skill is organized around a standing content calendar that carries over from one session to the next. Its calendar reference credits this calendar with making the work "a content operation rather than a one-off campaign," and gives Claude a short rule for it: "Extend it; do not rebuild it."

Persistence depends on a file. The working record is `content-calendar.md`, kept in the working folder. At its top sits a `Home:` line naming the one place where the owner looks at the calendar. Three values are allowed: `artifact`, which is the default, `notion: <page name or link>`, and `trello: <board name>`. On every run Claude is told to read this line first and to update that home only, never a second one. A file with no `Home:` line is treated as having the artifact as its home.

The line is also meant to survive a missing connector. When it names Notion or Trello and that connector is not available for the run, the skill has Claude keep the file up to date, deliver the artifact view, and tell the owner that the named home was skipped and why. The `Home:` line itself is left in place.

HubSpot changes which record is authoritative. With HubSpot connected, its staged queue is the system of record for whatever has already been scheduled, while the calendar covers everything that remains in draft.